Server-side compaction on the Claude API summarizes a conversation and carries on from the summary. Its savings depend on the session being long enough to need it. In the runs measured for Anthropic's platform docs, it removed roughly a third of the bill on the long run and saved nothing on the short one; such figures are directional, not guarantees. The summarization call is billed as any other request would be, and it appears under `usage.iterations`.